**Q: Which security functions in Panther does Claude power, and what skill level is the triage pitched at?**

Anthropic's case study on Panther, the cloud security monitoring platform, lists five key functions that draw on Claude in Amazon Bedrock:

- Interactive analysis and correlation of security alerts
- Automated alert triage at junior/mid-level analyst capability
- Recommending security rule refinement
- Detection-as-code feedback loops
- Novel pattern detection across enterprise data

The skill level is stated only for the automated triage, which the case study places at the capability of a junior or mid-level analyst. Panther founder Jack Naglieri said the company used Claude 3.5 Sonnet for more sophisticated analysis and smaller models like Haiku for simpler summarization.